**Q: My field description already says "or null", so Claude knows to leave it empty when nothing's there, right?**

Those two words permit `null`, but they never tell the model when it applies. State the condition in the prompt.

Claude Academy's Introduction to Evals course showed this in an August 2026 demo for Meridian, a fictional engineering consultancy. The prompt's `top_risk` line ended in "or null". Ten test reports had no risk section, so `null` was expected, yet Claude Haiku 4.5 wrote a sentence naming a risk in 5 of the 10. In case r045, the report said of a permit that "the team does not anticipate any issues with the renewal," and Haiku 4.5 still picked the permit as the top risk. Results will differ on newer models.